**An unanswered comment on a shared deck**

A teammate has left a comment asking Claude to revise a slide, and nothing has happened. The workaround is to take the comment's text to the original chat that produced the deck and paste it there. Commenting is one of two options open to people who hold edit access; the other is making the slide change by hand. Both options belong to Claude Slides, where teams share and edit decks directly in Claude.